# Questions and answers: testing a new Claude Skill

A Claude Skill packages your approach to a task so that Claude applies it automatically. It needs Code execution and file creation turned on, and it begins saving time once you have tested it.

**How should I run the test?**
Open a new conversation and phrase the request as you normally would. For a weekly update skill, that might be "draft this week's team update from these notes". Two checks follow: whether the skill was read, and whether the result matches your example.

**How can I tell that Claude loaded the skill?**
Claude's thinking shows "Reading [your skill's name]" when it loads one.

**What if that line never appears?**
The task as you described it didn't match the skill's name or description. You can adjust one of them, or you can mention the skill by name. Then repeat the request.

**The skill loaded. How do I judge the output?**
Place the result next to the example you pasted into the skill when you created it. Ask whether the structure is the same, and whether the register, the style and level of the writing, is the same.

**What do I do about differences?**
Treat anything you would still fix by hand as a line worth sharpening in the skill itself. If the skill called for at most three bullets per section and you find yourself trimming a longer list, tighten that instruction in the skill, since an edit to the draft fixes only that one draft.